`betaRefusalFallbackMiddleware` and `betaAutoResumeMiddleware` cannot be combined in the Anthropic TypeScript SDK. The second of these resumes turns that stop at `max_tokens`, the server timeout or `pause_turn`. A client that uses it should handle refusals with the `fallbacks` request param, where that param is available. This arrangement has a limit: fallbacks are not tried once a turn resumes.